Qodo Command is Qodo's Claude-powered CLI agent, an agent used through a command-line interface. It is aimed at complex bugs: it traces intricate code paths to identify fixes that would take engineers hours to find manually. According to Anthropic's customer story on Qodo, Qodo Command reached a top 5 placement on the SWE Bench Verified benchmark.